**Checking that your worker is connected**

After launching a worker for a Claude Managed Agents self-hosted sandbox (beta, Claude API), confirm that it reached its queue by looking for a polling count of 1 or more. Do the check from your own computer. The `ANTHROPIC_API_KEY` variable there must hold your Claude API key rather than the worker's environment key. In Python, with `environment_id` holding the ID of the environment:

```python
client = anthropic.Anthropic()
stats = client.beta.environments.work.stats(environment_id)
print(stats.workers_polling)
```

The count is the `workers_polling` field returned by `client.beta.environments.work.stats`.